A kitchen-remodeling firm is planning a document browser with three interactions: open the page to see everything stored, hover over an entry to see its details, and click to open the document itself. The developer wonders how many different read requests this takes on Claude Platform.

It takes three, one for each `GET` endpoint of the Claude Files API:

```
GET /v1/files                     ListFiles
GET /v1/files/{file_id}           GetFile
GET /v1/files/{file_id}/content   DownloadFile
```

Opening the page calls ListFiles, which lists files. Hovering calls GetFile, which returns the metadata of one file and is named `retrieve_metadata` in the SDK. Clicking calls DownloadFile, which returns the content of that file. Each path extends the one before it, first with the file's ID and then with `/content`. The Files API is out of beta, so these requests need no `anthropic-beta` header.